**A database restore wiped a customer's tokens**

Restoring from an older backup can erase the refresh token that you saved for a customer who approved `offline_access`. Claude Platform OAuth (beta) handles this in Linked billing the same way as a refresh token that was exposed, or a code exchange whose response never got stored. In each of these situations, end the existing connection and then send the customer through approval again. That sequence of unlink followed by a new approval is how you link a customer again when their connection has a refresh token.